**Re-adding desktop extensions after a move to Claude Enterprise**

Users should keep the `.mcpb` file of an extension they may need to reinstall, because Claude Desktop needs it to add such an extension again. Reinstalling happens in **Settings > Desktop app > Extensions** and works only when the organization's extension policy permits the extension. It becomes necessary after a migration from a cloud provider to Claude Enterprise for extensions obtained from the extension directory, and for extensions that fetch Python packages with the uv tool during installation. The latter are identified by `"type": "uv"` under `server` in `manifest.json`.